Removing duplicates from a backlog of security findings, estimating how exposed an organization's assets are, and drafting remediation tickets with the affected code paths pre-identified are all tasks that Anthropic says a frontier model can take on. They matter because triage needs experts to review and classify findings, which makes it a bottleneck. Anthropic groups these uses under the heading "Speeding up triage" in "Preparing your security program for AI-accelerated offense," its recommendations for defending against attackers who use AI.